# Interview prep: Claude Managed Agents for engineers who know the Agent SDK

These prompts come with model answers in Python terms. Claude Managed Agents is a beta product (header `managed-agents-2026-04-01`), and some details don't apply as written on Amazon Bedrock.

**"State the difference in one breath."**
With the Claude Agent SDK, I operate the process that runs the agent. With Managed Agents, Anthropic's infrastructure runs it. The ideas of agent, tool and session carry over, so porting is mostly a mapping of configuration objects.

**"Outline the ported program."**
First `client.beta.agents.create(...)`, next `client.beta.environments.create(...)`, then `client.beta.sessions.create(agent={"type": "agent", "id": agent.id, "version": agent.version}, environment_id=environment.id)`, and finally streaming and sending events. The first two happen once, and many sessions share their results.

**"Who calls a custom tool?"**
My client does. The SDK dispatched `@tool` functions automatically; here an `agent.custom_tool_use` event arrives, I run the function, and I send back the outcome:

```python
def get_weather(city: str) -> str:
    return f"{city}: 18°C, clear"

# for each agent.custom_tool_use event:
result = get_weather(**event.input)
client.beta.sessions.events.send(session.id, events=[{
    "type": "user.custom_tool_result",
    "custom_tool_use_id": event.id,
    "content": [{"type": "text", "text": result}],
}])
```

**"Describe the loop around that."**
I enter `with client.beta.sessions.events.stream(session.id) as stream:` and only then send the `user.message`. A `match event.type:` statement has three cases: `agent.message`, where I join `block.text` from blocks of type `"text"`; `agent.custom_tool_use`; and `session.status_idle`.

**"Do you break on every idle event?"**
No. The condition is `event.stop_reason and event.stop_reason.type == "end_turn"`, which checks that a stop reason exists before reading its type.